**`resources` (`Resources` in C# and Go) with two repositories**

`resources` is the session creation array that mounts GitHub repositories in Claude Managed Agents (beta); C# and Go spell it `Resources`. Each additional `github_repository` entry mounts one more codebase. In this Python example, both entries specify their own `url`, `mount_path` and `authorization_token`:

```python
resources = [
    {
        "type": "github_repository",
        "url": "https://github.com/org/frontend",
        "mount_path": "/workspace/frontend",
        "authorization_token": "ghp_your_github_token",
    },
    {
        "type": "github_repository",
        "url": "https://github.com/org/backend",
        "mount_path": "/workspace/backend",
        "authorization_token": "ghp_your_github_token",
    },
]
```